**Session budget (Claude Managed Agents)**

A session budget is an enforced spend cap that applies to one Claude Managed Agents session. The developer picks a maximum list cost when creating the session, and the platform pauses the session once spending reaches that figure. The feature exists because an agent running unattended has no natural point at which it stops spending: a research task with web search can drift into another hundred fetches, and a coding loop can keep retrying a flaky test until morning. Session budgets are part of the Managed Agents beta, under the `managed-agents-2026-04-01` header.